**I already have a 40-message history. Can the request that opens a Claude message thread include all of it, or does it have to start empty?**

Include all of it. The opening request of a message thread (a Messages API beta that briefly keeps the conversation server-side) is the request you would send anyway: the full conversation, `system` and `tools`. Add `"thread": {"type": "create"}` and the beta header `message-threads-2026-08-12`. The API then stores the conversation, Claude's reply included, under the `id` of the response. In Python, where `history` and `tools` are your own lists:

```python
client = anthropic.Anthropic()

first = client.beta.messages.create(
    model="claude-opus-5-6",
    max_tokens=1024,
    system="You help plan warehouse shifts.",
    tools=tools,
    messages=history,
    thread={"type": "create"},
    betas=["message-threads-2026-08-12"],
)
```

Hold on to `first.id`, which the next turn refers to.